**OpenAlex connector: questions from research offices, libraries and funders**

The OpenAlex connector lets Claude query the OpenAlex index of scholarly research, and its marketplace listing says it answers the questions that research offices, libraries and funders ask. The listing's examples include finding the researchers at a university who work on a topic. It also mentions finding the open-access journals in a field that have no fees, and the companies in a country that publish on a technology.